**Q: Putting Claude Mythos 5 and Claude Fable 5.2 side by side for a design review. On the headline specs, where do they actually differ?**

Price and knowledge cutoff are the two differences. Claude Mythos 5 costs $10 per million input tokens and $50 per million output tokens, with a reliable knowledge cutoff of January 2026. Claude Fable 5.2 is cheaper at $8 input and $40 output, and its cutoff is June 2026. The other headline specs line up: each model has a 1M-token context window, 128K tokens of maximum output, adaptive thinking that is always on, and a default effort of `high` on the Claude API. Mention access in the review too, because Claude Mythos 5 is available only to organizations verified through Anthropic's verification programs.